Tomasz joined a game studio as its new tools administrator. The handover notes disagree on whether every developer gets the same Claude Code configuration or whether each team gets its own, and he wants to know whether that arrangement was ever changed.

Claude Code managed settings have two serving modes: a single organization-wide settings document, or group-based profiles. A switch between the two is recorded in the Claude Compliance API as `org_claude_code_managed_settings_mode_updated`. Tomasz lists those records by filtering the activities endpoint:

```http
GET /v1/compliance/activities?activity_types[]=org_claude_code_managed_settings_mode_updated
```

This type covers the change of mode. Edits to an individual profile and replacement of the group-to-profile assignment list have their own types, `org_claude_code_managed_settings_profile_updated` and `org_claude_code_managed_settings_assignments_updated`.